**Network policy blocking an agent's MCP server**

An agent in Managed Agents (a beta feature of the Claude API) may use an MCP server whose host the environment's network policy blocks. A deployment built on that agent and environment then records a failed run. When reading results from `GET /v1/deployment_runs`, this conflict between the agent's MCP server host and the network policy is the one reported with `error.type` equal to `mcp_egress_blocked_error`.